Whenever a bike-share operator launches a new microservice, someone clicks through the Claude Console to let it call Claude without a stored key. The team wants its infrastructure repository's pipeline to take over that chore.

Workload Identity Federation (WIF) management in the Claude Admin API fits. A person first creates one federation rule in the Console with the `org:admin` OAuth scope, targeting an admin service account and matched to one exact workload identity. Automation cannot create that rule for itself.

After the pipeline's SDK or `ant` CLI client is configured for that rule, the pipeline can create and manage federation issuers (registered identity providers) and workspace-scoped federation rules through endpoints under `https://api.anthropic.com/v1/organizations/`. A curl-based pipeline exchanges its identity token itself and keeps the minted token in `ANTHROPIC_AUTH_TOKEN`. A federated token acts as a service account, so it cannot perform every operation that a signed-in admin user can.